Two backends serve the same quiz generator for corporate training firms. One talks to Claude with OpenAI-style client code, and the other runs on Amazon Bedrock. A developer put each firm's Anthropic-issued customer ID in the JSON body for both, and only later wonders whether both paths count.

The ID belongs to a user profile, which lets Anthropic attribute requests to one end customer. Where it goes depends on the route. With Claude's OpenAI SDK compatibility, `/v1/chat/completions` ignores a `user_profile_id` field in the request body, so the `uprof_` ID has to travel in a header:

```text
anthropic-user-profile-id: uprof_011CZkZCu8hGbp5mYRQgUmz9
```

Amazon Bedrock is the reverse case. There the user profile ID goes in the request body instead of the header. The OpenAI-style backend therefore needs the fix, while the body is the right location on Bedrock.